# Troubleshooting: Claude waits for Code Mode code instead of running it in the background

**Applies to:** Claude Code with Code Mode, the experimental feature in which Claude writes JavaScript that makes tool calls.

**Symptom:** A long build or test holds up the conversation, although you expected background code, which lets you keep talking to Claude and runs for up to two hours.

**Precondition:** Background code needs a session started in auto or `bypassPermissions` mode. If Claude still waits, check your current mode and how the session started, then match one of these cases.

### You picked the session from the `claude --resume` list on a version before v2.1.328

Exit, update Claude Code, and run the same `claude --resume` command with Code Mode on. If you prefer to stay on your version, swap `--resume` for `--continue`. Should Claude keep waiting after the update, start a new session in auto mode.

### You passed tool names to `--tools`

Start a new session in auto mode with Code Mode on, and leave the flag out.

### The session first started in auto or `bypassPermissions` mode

Press `Shift+Tab` until that mode is active again. If nothing changes, exit and run this with Code Mode on:

```bash
claude --continue --permission-mode auto
```

### The session first started in some other mode

Provided auto mode is available to you, exit and begin a new session with Code Mode on:

```bash
claude --permission-mode auto
```

Resuming the old session is not a reliable fix here, because on v2.1.331 or later Claude can keep waiting in it.